Short explanations can accompany each support ticket classification that Claude produces. Many traditional machine learning models, by contrast, offer little insight into how they reach a decision. With an explanation available for every routed ticket, a support team finds it easier to trust the automation and to adjust it when a change is needed.